# Advice column: "Can I keep thinking off as we upgrade Claude Opus?"

*We call the Claude Messages API over raw HTTP for a short labeling task. On Claude Opus 4.8 we never sent a `thinking` field and the model did no thinking. How do we preserve that on newer models?*

The answer depends on which model you move to.

**On Claude Opus 5, you can, but you have to ask.** Leaving the field out meant no thinking on Opus 4.8 and Opus 4.7. Opus 5 reverses the default and runs adaptive thinking when the field is missing. To switch it off, say so explicitly and watch the effort level, which lives in `output_config.effort`:

```json
"thinking": {"type": "disabled"},
"output_config": {"effort": "high"}
```

Opus 5 accepts `disabled` only when effort is `high` or lower. Send it alongside `xhigh` or `max` and the request comes back as a 400.

**On Claude Opus 5.5, Claude Opus 5.6 and Claude Sonnet 5.6, you cannot.** Thinking is always on for these three. The snippet above returns a 400, and lowering the effort does not help, because `disabled` is refused at every level. Trying to cap thinking with a budget returns a 400 as well. Two equivalent options remain: drop `thinking` from the body, or send `{"type": "adaptive"}`.

What you control on those three models is depth, through `output_config.effort`. Check the default before you compare results across versions. A request with no effort value runs at `medium` on Opus 5.5, Opus 5.6 and Sonnet 5.6, whereas Opus 5 runs it at `high`. If you want a particular level after the upgrade, write it into the request, for example `"output_config": {"effort": "high"}`.